An auction house's developer wants to mint the credential that the installer asks for, but has no Owner role in claude.ai and is unsure whom to approach. The catalog tools connect through an MCP tunnel in Claude Enterprise, and the credential is a setup token.

An Owner or Primary Owner creates it: they open the tunnel's page from **Organization settings > Tunnels** in claude.ai and make the token under **Setup tokens** for that tunnel.

The same person is needed again afterward. When setup passes, the Owner revokes each setup token obtained for this install, skipping any already revoked. A Helm install also needs any `tunnel-setup` Secret deleted.

If the tunnel is a research preview one (a **Beta** badge, a **Beta token**, or no **Connect tokens** section), this procedure requires release 3.0.0 or later.